**Office hours: three habits from older Claude models, revisited for Claude Opus 5**

A developer arrived with notes written for earlier Claude models and asked which ones still held.

*"I convert word counts at 0.75 words per token."* That rule matches the roughly 750k words per 1M tokens of models that predate the tokenizer introduced with Claude Opus 4.7. For Claude Opus 5, budget about 555k words, or about 2.5M Unicode characters, for the 1M-token context window. A 600k-word manuscript collection passes the old rule and fails the new one.

*"I tune `budget_tokens` for hard questions."* That is extended thinking, the manual mode on earlier models. Claude Opus 5 uses adaptive thinking: it settles on the amount of thinking itself, and your control is the effort parameter. Leave effort unset on the Claude API and Claude Opus 5 uses `high`.

*"I cache every system prompt and book reads at a tenth of the input price."* Two things need checking. Claude Opus 5 caches only prompts that reach 512 tokens, so a 300-token instruction is too short. The one-tenth figure is right for Claude Opus 5, whose cache reads are billed at 10% of its base input price, but it does not transfer across the model family:

- **5% of base input:** Claude Sonnet 5.5, Claude Sonnet 5.6, Claude Opus 5.5, Claude Opus 5.6
- **2.5% of base input:** Claude Mythos 5.1, Claude Mythos 5.2, Claude Fable 5.1, Claude Fable 5.2

The developer rewrote the cost sheet with one cache-read rate per model.